**What does "sandbox per session" mean for Claude Managed Agents, and how many ways are there to get it?**

It is a deployment pattern for self-hosted environments in Claude Managed Agents, which is in beta. Whenever a session runs, it gets a fresh sandbox, and that sandbox can be given a filesystem, resource limits, and network controls of its own. There are three ways to build the pattern. The first is Anthropic's Helm chart, which starts one pod per session on your Kubernetes cluster. The second is a spawn script: you write the script, and the `ant` CLI calls it to launch each sandbox. The third is the SDK poller, where your code picks up the work and launches the sandbox.